Some cells in a batch contract review need a person's decision: the provision is an edge case, the drafting is unusual, or the answer turns on a judgment that the column definitions don't capture. In those situations Claude has found something relevant but is instructed to hand the call to a human. The tabular-review skill in Anthropic's corporate-legal plugin (claude-for-legal repository) marks such a cell with the state `needs_review`.